**Q: Is there some way to handle my HubSpot sales work from inside Claude?**

Yes. The Claude plugin marketplace lists a plugin called HubSpot Sales, at claude.com/marketplace/plugins/hubspot-sales. It lets you run your HubSpot sales workflow directly from Claude, and it does so by adding skills that cover the full sales day. Those skills import contacts and deals into HubSpot, produce a prioritised morning brief, prepare you for calls with full CRM context, draft personalised follow-ups, log calls, update records and review your pipeline for stalling deals. The listing also states that everything writes back to HubSpot.